`drop_block` measurement is the way to test a slice of Claude API traffic for preserved-thinking breaks, where an edit to earlier history invalidates later `thinking` blocks. Each request in the slice sends the beta header and sets `prefix_mismatch_behavior` explicitly:

```http
anthropic-beta: thinking-binding-controls-2026-08-01

"thinking": {"type": "adaptive", "block_binding": {"prefix_mismatch_behavior": "drop_block"}}
```

Together these switch enforcement on for every request in the slice and add the report of affected blocks to the response.